A multi-step debugging session may benefit when Claude's earlier reasoning stays available, while a session short on context space may do better without it. Keeping more `thinking` blocks from previous assistant turns serves reasoning continuity, and clearing them more aggressively frees room. The Claude API hands this choice to the developer through thinking block clearing, a beta context editing strategy whose name in requests is `clear_thinking_20251015`.